**The checkpoint approach to genomic analysis with Claude**

The checkpoint approach is an incremental way to run genomic analysis with Claude. It has three stages: start with exploratory data analysis and visualization, review the patterns that appear, and then dive deeper into specific pathways. Pausing to review between stages lets the researcher steer the analysis toward the most interesting findings rather than trying to do everything at once.